**Is there a Code with Claude talk about prompting agents, as opposed to prompting for single replies? I keep hearing about one called a playbook.**

Yes, that is "The Prompting Playbook," a session from Anthropic's Code with Claude event. Its stated subject is "How to apply core prompting principles to agentic systems that plan, act, and adapt." The starting material is therefore the core principles of prompting, and the session addresses how those principles carry over to agentic systems, meaning systems that make plans, take actions, and adjust as they go. The session was recorded, and its page on claude.com offers the recording to watch, at https://claude.com/code-with-claude/session/ldn-the-prompting-playbook.